While tidying up configuration, an administrator at a Claude Enterprise architecture firm decides to write every Plugin's company-wide setting explicitly. For one Plugin she intends to send `available`, the same value its marketplace already supplies as a default, and she assumes that this has no effect.

It does have an effect. With the Set Plugin Installation Setting endpoint of the Claude Plugins API (`POST /v1/organizations/plugins/{plugin_id}/installation_settings/{target}`), writing the `organization` target stops the Plugin from inheriting its marketplace's default. This holds even when the value written equals that default. After the call, the Plugin holds `available` as an organization-wide setting of its own.

If she wants a Plugin to keep following its marketplace's default, she should skip the `organization` write for that Plugin. The Plugins API serves Claude Enterprise organizations only and excludes those with HIPAA readiness enabled.